**Our admin console shows one thing, but I want to know what's really being enforced in our organization. Can Anthropic's API tell me?**

Yes. The Compliance API has an endpoint called "Get effective organization settings":

```
GET /v1/compliance/organizations/{organization_id}/settings
```

It returns the settings currently in force for that organization. "Effective" means the enforced state after all policies are applied, so the result may differ from what is configured in the admin console. A mismatch between the two is therefore possible without either being wrong.

One thing the response leaves out is limits that come from a member's role. Read it as a picture of the organization's enforced settings, and don't use it to work out what one particular member is allowed to do.